**Q: We're new to evals and wrote a set of clean little synthetic tasks. I suspect they won't tell us much about our real traffic. Am I right to worry?**

Yes. The audit checklist in the eval-audit-and-sweep skill, from Anthropic's "Picking the Right Model" workshop, says synthetic toy tasks often fail to predict behaviour on messy real inputs, and that the reverse holds too. Its check has Claude take a handful of the eval's tasks and compare them to the user's actual production traffic or intended use case. Any obvious divergence should be named upfront, so that people reading the results can calibrate how far those results will transfer.